`403 Forbidden` is the failure that Claude Platform returns when an Admin API key lacks a scope that the called endpoint needs. The accompanying error message names the scopes that the endpoint accepts. Compare those names with the scopes selected for the key to see which one is missing, for example on an Enterprise Admin API key in a Claude Enterprise organization, whose reach is set by its scopes.